**Q: Did Aura Intelligence have to move onto AWS in order to use Claude in Amazon Bedrock? That sounds like a big migration for a small company.**

No migration onto AWS was involved, because Aura Intelligence was already there. In Anthropic's case study, Aura technical leader Setareh Lotfi said: "We were already using AWS services, particularly SageMaker for our data science stack. Having Bedrock align with our existing tools reduced development complexity and enabled better collaboration between our data science and engineering teams." The case study counts this connection between Amazon Bedrock and Aura's existing AWS infrastructure as a significant technical advantage of the integration for the workforce analytics company.